Nothing in a museum tour-guide bot edits history on purpose, yet long chats on the Claude API with Claude Sonnet 5.5 sometimes return a 400 error. The bot has a homemade stream parser, and a storage layer that joins neighboring text pieces into one.

Claude Sonnet 5.5 has preserved thinking, where altering earlier content can invalidate later thinking and fail the prefix check. Both components can alter assistant turns by accident. A serializer that discards block types it doesn't recognize, or that reorders, merges, or splits blocks, changes what came before every later block. A custom stream parser can lose a thinking block that received no text, although that block is complete because its `signature` holds the encrypted reasoning. The SDK's stream helpers keep such blocks. The bot should send back each response's whole `content` array, in order.